**Q: Which `thinking` settings block a per-message effort change? I'm on Claude Sonnet 5.5 with `between_tools`, which I didn't think counted as disabled.**

It counts for this purpose. Per-message effort (a Claude API beta that changes effort through a mid-conversation `system` message) returns a 400 error saying that effort cannot change when thinking is disabled in these cases:

- Claude Sonnet 5.5 with `thinking: {"type": "between_tools"}`
- Claude Opus 5 with `thinking: {"type": "disabled"}`
- Claude Haiku 5.5 with `thinking: {"type": "disabled"}`

You have two fixes. Omit the `thinking` field, which is named `Thinking` in the C# and Go SDKs, or send `thinking: {"type": "adaptive"}`. Either one lets you vary effort.